**Three levers to check when token use grows**

A team whose usage is climbing on Claude Models on Google Cloud (Anthropic managed), the Anthropic-run Claude API reached through a Google Cloud project, can look at three groups of Messages API features. Each group has a different mix of beta and non-beta items.

**1. The workload is large or repetitive.** Batch processing, token counting, fast mode and prompt caching are all supported, and none of them carries a beta label. Prompt caching comes with five listed capabilities:

- the 5-minute duration, which is the default
- the 1-hour duration
- automatic caching
- explicit cache breakpoints
- cache diagnostics

**2. You want control over reasoning.** Effort is available outside beta. So is thinking, in its adaptive, extended, interleaved and preserved forms, and so is the option of turning thinking off. Four related controls are beta: per-message effort, task budgets, thinking progress updates and thinking titles.

**3. Conversations run long.** This group leans toward beta. Threshold compaction and on-demand compaction are both beta, as are context editing, message threads and Resumable Messages. Mid-conversation system messages have no beta label, although two features listed under them do: mid-conversation tool changes and turn-scoped system messages.

A team that restricts itself to non-beta features can therefore use the whole first group, effort and the thinking modes from the second, and only mid-conversation system messages from the third. Before relying on any of them with a particular Claude model, confirm model support in the **Availability** section of that feature's page.